**Systematic Protocol Design & Endpoint Benchmarking with Claude's ClinicalTrials.gov connector**

Systematic Protocol Design & Endpoint Benchmarking is one of the use cases for the ClinicalTrials.gov connector in Claude. In this scenario, users design new clinical trial protocols based on industry standards and precedent studies. The precedents come from the NIH/NLM registry of more than 500,000 studies, which Claude reaches through the remote connector. Typical requests ask about common primary endpoints (the main outcome measures of a trial), the timeframes used to measure endpoints, investigators working in a therapeutic area, and the eligibility criteria that earlier studies applied.